Load tests for three regions run side by side in a web host's operations agent. Each finished test reports only its latency numbers, and nothing in the text says which job produced them.

The tests use async tools on the Claude API, with a model that supports them. Each call first gets a short running result (`"status": "running"`) naming its job. The output belongs in late results, which are later `tool_result` blocks with the original call's `tool_use_id`, and it stays out of the first running result.

With several calls running at once, each late result should repeat the work's ID. That can help Claude tell which call the output belongs to:

```json
{
  "type": "tool_result",
  "tool_use_id": "toolu_01",
  "content": "Job 12 finished: median latency 84 ms."
}
```

A final result doesn't need a `status`, so this one has none.